`connect-pinterest` is the account component of the MakeBox for Pinterest plugin for Claude. It checks the MakeBox for Pinterest account, and it connects or disconnects Pinterest accounts. It also has an explanatory role that covers three topics: plans, the monthly Pin allowance and errors. The plugin as a whole creates, publishes and schedules Pinterest Pins from Claude.